**Q: Is there a Claude plugin for working with Google Analytics?**

Yes. The Claude marketplace lists a plugin called Google Analytics by Markifact, and its stated purpose is to let you report on and configure Google Analytics in Claude. That covers two kinds of work: pulling data out of Google Analytics, and changing how Google Analytics is set up. The developer named on the listing is Markifact. If you are browsing the marketplace by category, you will find Google Analytics by Markifact filed under two of them, Marketing and Websites.